A session of the Claude API's bash tool, the persistent shell an application runs on Claude's behalf, accepts only non-interactive, command-line work. GUI applications cannot run in it. Neither can anything that waits for input on stdin, which rules out `vim`, `less` and password prompts. A command such as `cat test.txt`, which prints its output and exits without asking for anything, fits within these limits.